**Q: How did the rulebook-driven toml port keep a seemingly unused branch alive under strict TypeScript checking?**

It used a wider type. In the run1-toml migration from Anthropic's code-migration-kit-with-claude-code (toml 0.10.2, Python to TypeScript), the inventory row for encoder.py:260 explicitly forbade deleting the flatten-loop branch in `TomlArraySeparatorEncoder.dump_list`. Following that row, Translation A, the rulebook-based port, typed the variable this way so the branch survived strict tsc, the TypeScript compiler:

```ts
t: Array<string|number|(string|number)[]>
```

The branch matters when a subclass overrides `dump_value` to return an array, which Python allows. According to the run's difference report, the inventory row had anticipated exactly that subclass case.